**Safety Case Transcripts are byte-for-byte copies of the API call, right? Ours don't match our own logs.**

They aren't exact copies, so a mismatch is expected. In Enterprise Frontier Safeguards (beta), a Transcript is a readable JSON copy of one message (your prompt and Claude's response) that belongs to a Safety Case, which is Anthropic's request for your team to investigate a set of messages. It can differ from the original in three ways:

1. Anthropic redacts MCP server tokens.
2. Anthropic removes thinking blocks.
3. An image or a document can show up as a placeholder.

If you want to line a Transcript up with your own record, its `id` field is the message ID. Comparing the full contents will turn up the differences listed above.